`client.files`, used with no beta header, carries all four management operations for the Claude Files API in TypeScript: `list`, `retrieveMetadata`, `delete` and `download`. The header is unnecessary because the Files API is out of beta, and calling it this way requires `@anthropic-ai/sdk` 0.119.0 or later. On Amazon Bedrock and Google Vertex AI, the Files API is not available at all.

```typescript
import Anthropic from "@anthropic-ai/sdk";

const client = new Anthropic();
const id = "file_011CNha8iCJcU1wXNR6q4V8w";
for await (const f of client.files.list()) console.log(f.id);
await client.files.retrieveMetadata(id);
await client.files.download(id);
await client.files.delete(id);
```